**Background MCP task warning after an edit or rewind**

The background MCP task warning arrived in Claude Code 2.1.359 on January 5, 2027. It tells you that a task running in the background on an MCP (Model Context Protocol) server may still be running. Two conditions trigger it together: you edit or rewind the message that started the task, and the MCP server doesn't confirm that the task stopped. The release added this warning outside the terminal.